A contractor chose her favorite cloud environment weeks ago, and Claude Code has honored it in every project but one. In a client's repository, `claude --cloud` keeps starting sessions somewhere else.

The place to look is the repository's `.claude/settings.json`. The Claude Code setting `remote.defaultEnvironmentId` picks the default cloud environment for CLI-created cloud sessions, and an Anthropic-hosted environment ID, one that starts with `env_`, is allowed in any settings file: user, project, local, or managed. Such an ID follows the standard settings precedence, so a value in project settings overrides the pick stored in her user settings. The client's file might contain:

```json
{
  "remote": {
    "defaultEnvironmentId": "env_0123abcd"
  }
}
```

This override applies to `env_` IDs. A self-hosted ID, which starts with `ccpool_`, is ignored when it appears in a repository's project or local settings.